**Q: Say a court order or a contract conflicts with the GPL v3.0. I'd have thought that gets me off the hook for the conflicting license terms. Does it?**

No. Section 12 of the GNU General Public License v3.0, "No Surrender of Others' Freedom", says conditions imposed by court order, agreement or otherwise that contradict the License do not excuse you from its conditions. If you cannot convey a covered work so as to satisfy both the License and your other pertinent obligations simultaneously, you may not convey it at all. Its example is agreeing to collect a royalty for further conveying from your recipients: satisfying both means refraining entirely from conveying the Program. The anthropics/skills repository reproduces this license in THIRD_PARTY_NOTICES.md for FFmpeg 7.0.2.